Self-rendered custom UI in the Zoom Meeting SDK for Windows, where the app draws raw YUV420 frames itself, opens up custom video processing such as filters, watermarks, overlays and effects. It also allows separate windows per participant, picture-in-picture, recording or streaming with effects applied, and any layout. The costs, as the Zoom plugin's Meeting SDK (Windows) skill states them, are more code because the app handles all rendering, conversion of YUV420 to RGB/BGRA for display, management of frame buffers and timing, and higher CPU usage if the work is not GPU-accelerated.